# Q&A: outputs and security of the bump-plugin-shas action

The `bump-plugin-shas` action is a GitHub composite action in the `anthropics/claude-plugins-community` repository. It refreshes the pinned commit SHAs of external entries in a plugin marketplace's `marketplace.json`, validates each one at its new SHA, and opens a single pull request with the passing bumps.

**What does bump-plugin-shas hand back when it finishes?**

The `bump-plugin-shas` action in `anthropics/claude-plugins-community` has three outputs: `bumped`, `skipped` and `pr-url`. The first two are JSON arrays that describe individual marketplace entries. `bumped` covers the entries whose pinned SHA was updated, and `skipped` covers the entries that were passed over, each with a reason. The third, `pr-url`, is the URL of the pull request that carries the bumps, and it is empty when there was nothing to bump.

**I'm new to this repo and I'd love to post a little summary after the nightly run, something like "this plugin moved from one commit to another." Is that information available anywhere?**

It is in the `bumped` output of `bump-plugin-shas`. That output is a JSON array whose elements have this shape:

```
{name, old_sha, new_sha}
```

Each object gives the plugin's `name`, the commit it was pinned to before (`old_sha`) and the commit it is pinned to now (`new_sha`). An entry is updated in `marketplace.json` only after `claude plugin validate` passes on a clone at the new SHA, and the `max-bumps` input, which defaults to `20`, caps how many stale entries one run handles.

**The skipped list is just an array of plugin names, right?**

No. The `skipped` output of `bump-plugin-shas` is a JSON array of objects, and each one has two fields:

```
{name, reason}
```

The `name` identifies the marketplace entry and the `reason` explains why it was passed over. One case that is recorded there involves an entry listed as `releases-only` in the `tracking-config` file, meaning that it follows published GitHub releases instead of HEAD. If the upstream has no published release (HTTP 404), the pin is held quietly and the entry is recorded in `skipped`.

**We've run this for a while, and I assume `pr-url` comes back blank on nights when every pin is already current. Correct?**

That is correct. The `pr-url` output of `bump-plugin-shas` holds the URL of the bump pull request, and it is empty if there was nothing to bump. When passing bumps exist, the action commits them all to the branch named by the `pr-branch` input (default `bump/plugin-shas`), pushes, and opens or updates a single pull request. The body of that pull request links back to the workflow run as the validation evidence. A later step that reads `pr-url` should allow for the empty value.

**Contributors write the repository addresses in the marketplace file. What stops a nasty one from reaching the shell?**

The `bump-plugin-shas` action takes the same security posture as step 30 of its companion action, `validate-plugins`. The contributor-controlled `url` and `path` values are validated before any shell use, against two checks: the host allowlist and the metacharacter blocklist. The allowlist comes from the `allowed-hosts` input, whose default is `github.com gitlab.com bitbucket.org`, and it is the same SSRF allowlist that `validate-plugins` uses. The marketplace CI actions reuse `validate-plugins/lib/common.sh` for these safety predicates.

**I figured each plugin gets cloned into a folder named after the plugin. Couldn't a crafted name mess with that?**

The folder is not named after the plugin. In `bump-plugin-shas`, the clone target path is derived from the entry's index and never from the plugin's name, so the name plays no part in choosing where the clone lands. Shell handling follows a second rule as well: all interpolations, meaning the places where a value is substituted into a shell command, are quoted with `--` markers. Both measures are part of the posture that the action shares with step 30 of `validate-plugins`.

**So the cloned repo's own code never runs?**

Right. When `bump-plugin-shas` finds a stale entry, it clones the upstream repository at the new SHA and runs one thing against that content:

```
claude plugin validate
```

No code from the cloned repository is executed. The command is the same check that step 30 of the `validate-plugins` action would run. Entries that pass it are updated in `marketplace.json`, while entries that fail validation are skipped and listed in the run summary. Because the check runs inline before the pull request opens, the bump workflow run itself serves as the CI evidence.